The head of strategy at a growing firm must decide which accounts the sales team should pursue, estimate how large a new market is, and work out how to stand against competitors. She wants these choices to rest on data, and she wonders whether one tool in Claude could serve her colleagues in sales and marketing too.

The Claude marketplace listing for Phoenix by HG Insights addresses all three groups. It states that Phoenix uses agent-based automation to answer complex business questions, and that this helps sales, marketing and strategy teams make data-driven decisions. The listing names three subjects for those decisions: target accounts, market sizing and competitive positioning. The plugin supports this work, by its listing's account, by giving Claude access to B2B data on companies' technologies, spending patterns and firmographic (business profile) details.